# Troubleshooting: 403 and 404 errors from Claude in Amazon Bedrock (Python SDK)

When a request made with the `AnthropicBedrockMantle` client in Anthropic's Python SDK fails, the SDK raises an error and Python prints it in the terminal. Search that output for one of two names.

## PermissionDeniedError

**Meaning:** AWS refused the request with status 403. The credentials that were sent aren't allowed to make it.

**Fixes, in order:**

1. **Refresh the sign-in.** Credentials from IAM Identity Center are short-lived and may have expired. Run `aws sso login`, finish in the browser, and run the script again.
2. **Ask the admin to review access.** The role needs the AWS managed policy `AmazonBedrockMantleInferenceAccess`. A model's first call in an account can start an AWS Marketplace subscription, so that call also needs `aws-marketplace:Subscribe`, `aws-marketplace:Unsubscribe` and `aws-marketplace:ViewSubscriptions`, along with a payment method on the account for Marketplace purchases. Admins may remove these three permissions once every model the account will use is subscribed, because only a model's first use requires them.
3. **Wait, if this is the account's first call to the model.** For a first call to Claude Sonnet 5, allow 2 minutes after the permissions are in place and then retry. The subscription can take up to 2 minutes, and calls may be refused until it finishes.

## NotFoundError

**Meaning:** AWS answered with status 404 because it couldn't find something the request named.

**Fix:** Inspect the model ID. In Claude in Amazon Bedrock, model IDs begin with `anthropic.`, and Claude Sonnet 5 must be written exactly like this:

```python
model="anthropic.claude-sonnet-5"
```

## Anything else

Look the error up on AWS's page of Amazon Bedrock error codes.